Kwame's platform team maintains an internal program that fetches short Google tokens for the company's other tools. He'd like the desktop Claude app to rely on that program too, instead of adding another login route.

The helper script method fits when your own tooling gets Google access tokens. It's one of four ways Claude Desktop on 3P (19.9903.0 or later) authenticates to Claude Models on Google Cloud (Anthropic managed), which is the Claude API run by Anthropic and billed through Google Cloud.

A helper script is an executable, installed on each device, that prints a Google access token. Kwame installs his on every machine, opens **Developer > Configure Third-Party Inference…**, sets **Credential kind** to **Helper script**, and enters the script's absolute path. With this method Claude Desktop finds the models itself, so he has no model list to fill in.